Step 1 of the trade-study-report skill in Claude for Manufacturing loads the trade study matrix and validates two things: that the criterion weights sum to 100, and that every option has a score against every criterion. When a score is missing, the skill reports the gap instead of imputing a value. In its words, "An unscored cell is a finding, not a zero," and filling it with a guess is the failure this step exists to prevent.